Minutes before showing a build to colleagues, a solutions architect wants a quick check that the preview site actually loads. He is running Anthropic's Long-Horizon Coding Agent Demo, the archived re:Invent 2025 project in anthropics/riv2025-long-horizon-coding-agent-demo, in which an agent builds a web app and deploys a live preview.

The harness, the code that runs the agent, has its own end-to-end (E2E) tests for this purpose. They are Playwright tests in `e2e-tests/smoke.spec.ts`, and they verify that the deployed preview URL is reachable. ONBOARDING.md gives the command as:

```bash
npm test:e2e
```

The file `playwright.config.staging.ts` is the Playwright configuration that points at the staging CloudFront URL; the demo hosts its frontend on S3 and CloudFront. These smoke tests check reachability. The tests of the generated app itself are a separate layer, written by the agent while it builds.